Target, certificate and promotion policy are three terms defined in Anthropic's guide "How to prepare for AI-driven code modernization projects." The target is the tech stack and behavior the modernized code must have. The certificate is the set of conditions that changes must meet to be considered correct in the target state. The promotion policy is the path by which certified changes get into production at the rate they are produced. They are the subjects of the first three of the guide's six steps, in that order.